Before asking Claude for help with a wedding toast, a man swaps every real name for a placeholder, because he worries that a usage study at Anthropic might someday quote a story about his brother.

The system that handles such studies is Clio, Anthropic's tool for privacy-preserving analysis of how its products are used. When Anthropic runs Clio for research or to analyze product usage in aggregate, the system automatically anonymizes and aggregates the information. It extracts only general patterns and trends and omits private or sensitive details. The anonymizing step happens inside Clio automatically, so family names and anecdotes are the kind of content it is designed to leave out of its output.

This describes research and aggregate analysis only. A different version of Clio, used to improve Anthropic's safety systems, yields results that can be linked to individual accounts and that only a small number of authorized staff may view.